# Worked example: pairing a Datadog connector with its plugin in Claude Tag

Priya is an Owner in her Claude organization. She has connected a Datadog API key so that Claude Tag can help with incidents in the Slack channel `#incidents`. The key makes the Datadog API reachable. A Datadog plugin, a packaged set of skills (reusable instructions for a tool or process), would tell Claude which endpoints answer which questions, and a plugin should be added wherever its connector applies.

**Option A: start wide, then narrow.** Priya could go to **Claude's access**, select the **Skills and plugins** tab, click **Add**, pick the Datadog plugin, and click **Add**. That covers all of Slack. To restrict it afterward, she would open the plugin's page from that tab and use **Assign access**.

**Option B: add it to one channel.** Her connector applies only to `#incidents`, so she chooses this route. On the channel's page, under **Claude's access**, she clicks **Add** and selects **Plugin**. The dialog lists only items already on the **Skills and plugins** tab, and the Datadog plugin isn't among them. As an Owner, she can search further: she types its name and finds it under **More from your organization's library**, picks it, and clicks **Add**. A Claude Tag admin could run the same search only with a custom role that sets **Libraries** to **Can view** or **Can manage**.

**Checking the result.** An incident thread has been open since morning. It keeps the plugins and skills it began with, because additions and removals apply to new threads only. Priya asks the on-call engineer to start a fresh thread, and the session there has the Datadog plugin.